A failed attempt to remove an organization member through the Claude API can take two forms. It may be one of the general HTTP errors that any method can return, or it may be an error specific to the beta Remove User endpoint, `DELETE /v1/organizations/users/{user_id}`, such as `concurrent_membership_change`. To identify an endpoint-specific failure, a client parses the response body and reads the value of `error.details.error_code`.